**Q: Signature check: what goes into `events.stream` versus `events.send` for Managed Agents in Python?**

Both methods start with the same positional argument, the session ID. That is the identifier beginning with `sesn_` that you kept when you created the session in Claude Managed Agents (beta, header `managed-agents-2026-04-01`). For reading, the session ID is all you need to pass to `stream`. For writing, `send` also takes `events=[...]`, a list of event objects:

```python
session_id = "sesn_..."

with client.beta.sessions.events.stream(session_id) as stream:
    client.beta.sessions.events.send(
        session_id,
        events=[{"type": "user.message", "content": [{"type": "text", "text": "Deploy main to staging."}]}],
    )
```

Here `client` is `Anthropic()` from the Anthropic Python SDK. Even one event goes inside a list. The ID that starts with `agent_` belongs to the agent and is a different value from the one these calls take.